**Writing my own crop tool: is cutting out the rectangle enough, or does it need to do more?**

*Right now it returns the selected patch at its original size.*

Enlarge it as well. For Claude Fable 5.1, an image-cropping tool should hand back the chosen region of the image both cropped and enlarged, so your current version does only half the job. A region returned that way lets the model examine specific details in more depth, for instance the tick labels in one corner of a dense chart. It also scales test-time compute (the computation spent while the model works on your request) with image tokens. A working definition to compare against is in the crop tool recipe at https://platform.claude.com/cookbook/multimodal-crop-tool.